**Q: Subagents, skills, agent teams, workflows... they all seem to handle multi-step jobs in Claude Code, and honestly they blur together for me. What really separates them?**

All four can run a multi-step task. The difference is who holds the plan and picks the next step.

- **Subagents** (workers Claude spawns): Claude decides what runs next, turn by turn.
- **Skills** (instructions Claude follows): Claude decides, following the prompt.
- **Agent teams** (a lead agent supervising peer sessions): the lead agent decides, turn by turn.
- **Workflows** (scripts a runtime executes): the script decides.

In the first three, Claude acts as the orchestrator. A dynamic workflow moves the plan into JavaScript code that Claude writes for your task. On Pro, workflows need enabling from the Dynamic workflows row in `/config`.